**Owner and practice-area tables in the `/deadlines` report**

The `/deadlines` report in the legal-clinic plugin (anthropics/claude-for-legal) includes a table by owner student, the student responsible for a deadline, to show how the workload is distributed:

```markdown
| Student | Overdue | Next 7d | Next 14d | Total active |
|---|---|---|---|---|
```

The same table is repeated grouped by practice area. A final part lists unassigned deadlines and raises a flag for any active deadline with no `owner_student` value.